**`/regulatory-legal:gaps`**

`/regulatory-legal:gaps` is the open gaps tracker of the regulatory-legal plugin in Anthropic's claude-for-legal repository. The plugin compares new regulations with a user's internal policies and surfaces gaps, and this skill reports on those that remain open. In the words of the plugin's cold-start interview, it shows "What's flagged and not yet closed across your portfolio, with owner and deadline."